**Knowing how much an MCP extension may change**

Someone implementing an optional extension to the Model Context Protocol (MCP) can learn which changes are permitted, who signs off on them, and what to expect by checking the extension's stage. The possible stages are Experimental, Beta and Stable, and promotion into the core specification can come afterward. The Extension Maintainer approves changes whichever stage applies. This system is the MCP extension lifecycle, described in full in SEP-3392: Extension Lifecycle.